The Humantic AI plugin for Claude, a buyer intelligence tool for sellers, is marked Verified under developer tier in the Claude marketplace. Verified plugins come from developers whose identity Anthropic has verified. For this plugin, the maker named on the listing is Humantic AI, Inc., so the label refers to Anthropic's verification of that developer's identity.